A finished project folder may need a new name so that stored memory stays tidy. Through the Claude API memory tool, Claude can ask your application to make the change:

```json
{
  "command": "rename",
  "old_path": "/memories/current",
  "new_path": "/memories/completed"
}
```

The recommended confirmation for this request is `Successfully renamed /memories/current to /memories/completed`. Files can be renamed or moved in the same way. The root directory `/memories` is the exception: Claude's tool description forbids changing its name, so your code should refuse it as the `old_path`. This move-or-relabel operation is the `rename` command.